Two teams can deploy the same tunnel software and end up with different levels of security, since configuration and operation affect the result. One might restrict `upstream.allowed_ips` and monitor logs while the other does neither. What both receive from the design itself is outbound-only connectivity, encryption from end to end, and IP validation, the strong defaults of MCP tunnels on Claude Platform, a research preview feature.